**Q: A colleague told me pdftotext can give you the position of the text as well as the words themselves. Is that true, or do I need to write code for it?**

Your colleague is right. pdftotext, one of the poppler-utils command-line tools, has a `-bbox-layout` option that writes XML containing precise bounding-box coordinates for each text element. A bounding box is the rectangle that encloses a piece of text on the page. The pdf skill's REFERENCE.md in Anthropic's anthropics/skills repository gives the command below and describes this form of extraction as "essential for structured data".

```bash
pdftotext -bbox-layout document.pdf output.xml
```

The input here is `document.pdf`, and the XML with the coordinates is written to `output.xml`.